**Q: I saw a Claude Code plugin with a `hooks/hooks.json` file, so I made one like it for my own project to keep things tidy. None of my hooks run. Is my path wrong?**

No path will work, because Claude Code has no standalone hooks file for project or user configuration. A separate `hooks/hooks.json` is loaded only by plugins, which is why you saw it there. For your own project or user setup, hooks defined in a standalone file never fire.

Move the definitions into `settings.json`, under the `"hooks"` key. For a project that is `.claude/settings.json`, and for your user-level configuration it is `~/.claude/settings.json`. Then run `/hooks` in a session, which lists the active hook configurations, to confirm that yours loaded.